**Q: People keep saying MCP tools are "model-controlled." Can someone give me a concrete case? The phrase is too abstract for me.**

Suppose a user asks Claude to "calculate the square root of 3 using JavaScript." The user has stated a task, and Claude is the one that decides to use a JavaScript execution tool to run the calculation. That decision is what "model-controlled" means in MCP (Model Context Protocol): a tool is a function available to the model, and the choice to call it belongs to the model. Claude then takes the result of the JavaScript tool and uses it directly to complete the request. The application code did not schedule that call, and the user did not launch a predefined workflow.